**Q: I heard Claude Managed Agents got self-hosted sandboxes and MCP tunnels in May 2026. Both were generally available at launch, right?**

No, neither one launched as generally available. Anthropic announced the two additions to Claude Managed Agents on the Claude Platform on May 19, 2026, at different release stages. Self-hosted sandboxes, which let an agent execute tools on infrastructure you control or with a managed sandbox provider, came out in public beta. MCP tunnels, which connect agents to Model Context Protocol (MCP) servers inside your private network, came out in research preview, and you had to request access to get started. Anthropic said that both features work within the same core primitives supported by Managed Agents.